An Admin setting up organization discovery in the Claude Console, so that coworkers can find and join the organization at sign-up, doesn't have to add the organization owner's email domain by hand. That domain shows up automatically on the Domains list on the Security page. To let people search for it, the Admin still clicks the toggle under Discoverable. The feature can't be enabled while the organization has single sign-on (SSO) turned on.